**Decision guide: keeping Claude Security finding status in step with a team's workflow**

A finding is an issue that Anthropic's Claude Security has reported in a project's code. In the version announced on October 21, 2026, some status changes happen automatically and others can be made through the new API.

**If the fix has landed in the code:** Claude Security handles the update. It compares open findings with the code that changed and marks them fixed. The team may have made the fix in Claude Code or in a separate process; Anthropic noted that most fixes happen outside the tool that found the issue.

**If a fixed issue comes back:** the finding reopens automatically when Claude Security finds the issue again.

**If an existing workflow needs to change a status:** use the API, which can resolve or reopen findings.

**If another tool needs the data:** the API lists and reads both projects and findings.

**If a system should hear about new issues:** use webhooks, which can send a notification when a new finding lands.

**If project setup belongs in the workflow too:** the API also creates and manages projects and their repositories.

**If the question is how far a token reaches:** a personal access token, which a user creates in Claude Security settings, is bounded by that user's own access. It cannot see or change anything that the user cannot.